Last week a foreign-trained lawyer kept missing questions on hearsay exceptions. She wants her next round of Evidence practice to press on that weakness and to explain each mistake while it is fresh.

During a session of the `bar-prep-questions` skill, in the law-student plugin of Anthropic's claude-for-legal repository, Claude reads `session_history`, the record of earlier sessions, and weights the new questions toward subtopics she has missed before. If hearsay exceptions appear there as weak, more of the set leans that way.

Claude presents the questions one at a time. After each answer it shows the correct choice and explains why every wrong answer is wrong. Jurisdiction handling applies throughout, so where her state's rule differs from the UBE/majority rule, the explanation says so explicitly.